**Two kinds of claude.ai project, two kinds of ID**

Project tags are labels, such as `cost_code` set to `CC-4410`, that a Claude Enterprise organization attaches to claude.ai projects to classify usage and cost. The Admin API endpoints that manage them are in beta for eligible organizations, under the `ce-project-tags-2026-10-09` beta header. A request to read or change a project's tags needs that project's ID, yet none of these endpoints returns a list of projects. The ID has to be found somewhere else, and the place depends on the kind of project.

A *classic project* bundles chats. Its ID begins with `claude_proj_`, as in `claude_proj_01KGp4eZNug9ri4kE35RSppq`. The ID that appears in a classic project's claude.ai URL is a different one, so copying from the browser doesn't give you what the API needs. Three sources supply the right ID: a CSV export in claude.ai, the Analytics API, and the Compliance API.

A *project in the new projects experience* is a single ongoing conversation in which Claude coordinates related work. Its ID begins with `chan_`, and here the URL is the right place to look. Anyone who can open the project can take the part of the claude.ai URL that follows `/project/` and stops before any question mark. The project tag endpoints accept that `chan_` ID in the same position where a `claude_proj_` ID would go.

The two kinds meet when a classic project is upgraded to the new projects experience. From then on, new work runs in the upgraded project, and that project has an ID of its own. A system that stores one ID for each project should plan for this, because the stored classic ID no longer identifies the place where new work happens.